# Code review: a script that syncs cost codes to project tags

This Python script uses the Anthropic SDK to copy cost codes from an internal list onto claude.ai projects. It calls the Admin API for project tags, a beta for eligible Claude Enterprise organizations. A project tag is a label like `cost_code` = `CC-4410` that reports use to group usage and cost. Here `records` is the team's own list of dictionaries.

```python
client = anthropic.Anthropic()

for record in records:
    if not record["id"].startswith("claude_proj_"):
        continue
    if record["archived"]:
        continue
    client.beta.organization.apps.projects.tags.update(
        record["id"],
        tags={"cost_code": record["cost_code"]},
    )
```

**The prefix filter drops valid projects.** Only classic projects have IDs that start with `claude_proj_`. Projects in the new projects experience use `chan_` IDs, and the tag endpoints support them equally. The script should accept both prefixes.

**The API does not require the archive check.** Setting a tag on an archived project works as it does on any other. Keep the check only if the team has its own reason to skip these projects.

```python
for record in records:
    if not record["id"].startswith(("claude_proj_", "chan_")):
        continue
    client.beta.organization.apps.projects.tags.update(
        record["id"],
        tags={"cost_code": record["cost_code"]},
    )
```

**Error handling still has to be added.** The author proposed marking a record as deleted whenever the API answers `404`. That rule would mislabel projects. Those that claude.ai creates for a feature of its own get a `404`, and so do existing projects protected with trusted devices. The known causes are only a partial list, so the handler should record the ID for follow-up and leave the project's status as unknown.